"Claude account with subscription" is the login method that Claude Enterprise users choose to connect Claude Code to their enterprise account. After installing Claude Code, the user starts it in the terminal:

```bash
claude
```

They then select "Claude account with subscription" and authenticate through Enterprise single sign-on (SSO) with their corporate credentials. On successful authentication, the seat subscription is linked to Claude Code automatically. The seat type must include Claude Code: Premium on legacy seat-based plans, or Chat + Code or Claude Enterprise on usage-based plans.